Months ago, Tomás made a quick choice about whether his Claude Pro chats could help train Anthropic's models. He is a freelance translator, and he has since changed his mind. He assumes the decision is locked in and has been thinking about opening a fresh account to start over.

A new account isn't needed. Users of Claude's consumer plans (Free, Pro and Max) can change their privacy settings for model training at any time. The setting is called Model Improvement, and it is found in Privacy Settings at https://claude.ai/settings/data-privacy-controls. It governs whether Anthropic may use chats and coding sessions to improve Claude.

If Tomás turns it off, Anthropic won't use his previous or new chats or coding sessions for future model training. His data does remain in training runs already in progress and in models that have already been trained.